**How to read and change account settings with the Zoom Accounts API**

These steps follow the Accounts reference (`references/accounts.md`) in the rest-api skill of the Zoom plugin for Claude.

1. **Start from the base URL.** The reference gives it as `https://api.zoom.us/v2`. The canonical OpenAPI JSON for this product area is published at https://developers.zoom.us/api-hub/accounts/methods/endpoints.json.

2. **Check scopes before writing code.** The reference notes that scope names are defined per operation and frequently use granular scope names. Look up the exact scopes on the Zoom API Hub page for each operation you plan to call.

3. **Pick the settings path.** General settings, locked settings and webinar registration settings each have one path that takes `GET` to read and `PATCH` to update. The operation ID follows each path:

```
GET   /accounts/{accountId}/settings                accountSettings
PATCH /accounts/{accountId}/settings                accountSettingsUpdate
GET   /accounts/{accountId}/lock_settings           getAccountLockSettings
PATCH /accounts/{accountId}/lock_settings           UpdateLockedSettings
GET   /accounts/{accountId}/settings/registration   accountSettingsRegistration
PATCH /accounts/{accountId}/settings/registration   accountSettingsRegistrationUpdate
```

Locked settings sit directly under the account at `lock_settings`, while webinar registration settings are nested beneath `settings`.

4. **Switch methods for virtual backgrounds.** Virtual background files also live under `settings`, but they do not follow the `GET` and `PATCH` pattern. Uploading uses `POST` and removing uses `DELETE`, both on the same path:

```
POST   /accounts/{accountId}/settings/virtual_backgrounds   uploadVB
DELETE /accounts/{accountId}/settings/virtual_backgrounds   delVB
```

In every path above, `{accountId}` is a placeholder for the ID of the account being read or changed.